Marek runs reliability reporting for a software team and was skimming Anthropic's oncall-kit repository on GitHub for material for a quarterly review. He opened `test-fixtures/corpus/threads/INC-2002.md`, saw a dated outage with a named responder, and wondered whether he could cite it as something that really happened.

He can't. The file's heading settles it:

```
# INC-2002 — 2026-05-07 (FICTIONAL — test fixture)
```

A test fixture is sample data, and this one is a made-up incident-channel thread. The responder, Priya Shah, is part of the sample. So are the date of 2026-05-07, the `ci-failure-rate` alert at 12:24, the runner image update that broke an env var, and the resolution at +41m. Marek can describe INC-2002 as a fictional example from oncall-kit, but he should leave it out of any list or count of real incidents.